A fitness-app studio runs Claude Opus 5.5 as an agent that closes small bug tickets overnight, and the lead engineer can't decide how hard to let it work. Effort is the Claude Platform setting that trades cost for intelligence, and Anthropic measured four levels for Claude Opus 5.5 alone on its internal agentic-coding benchmark of 370 repository tasks:

| Effort | Attempts solved | Cost per attempt |
| --- | --- | --- |
| `low` | 74.8% | $0.35 USD |
| `medium` (default) | 86.6% | $0.84 USD |
| `high` | 88.4% | $1.38 USD |
| `xhigh` | 91.1% | $4.11 USD |

The step from `low` to `medium` added 11.8 points for $0.49 USD. Going from `high` to `xhigh` added 2.7 points at roughly three times the cost. The studio can start at `medium` and test the neighboring levels on its own tickets.